**Review levels in Code Review**

Review levels are an addition to Code Review listed in the Claude Code 2.1.304 changelog. There are three of them: Quick, Standard and Deep, with Standard as the default. Owners choose the level for the organization, and they can also give individual repositories their own level.